**The follow-up ignores what Fable worked out earlier**

You run the first turns on Claude Fable 5.2 and pass the follow-up to a different model, which answers without Fable's reasoning. That is expected whenever the earlier model is Claude Fable or Claude Mythos 5.2, 5.1, or 5 and the new one can't read its thinking blocks. Four destinations are in that position for all of those versions: Claude Haiku 5.5, Claude Sonnet 5.5, Claude Sonnet 5.6, and Claude Opus 5.5.